**Q: How does my page find out when someone joins, sends a chat message or shares their screen in an embedded full-page Zoom meeting?**

A: Subscribe with `ZoomMtg.inMeetingServiceListener()`, the event mechanism of Client View in the Zoom Meeting SDK for Web. It takes an event name and a callback that receives `data`:

```javascript
ZoomMtg.inMeetingServiceListener('onUserJoin', (data) => {
  console.log('User joined:', data);
});
```

The events shown in the Zoom plugin's zoom-meeting-sdk-web skill include the user events `onUserJoin`, `onUserLeave` and `onUserUpdate`, plus `onUserIsInWaitingRoom` for the waiting room. `onReceiveChatMsg` covers chat, `onRecordingChange` covers recording status, and `onShareContentChange` covers screen sharing. `onJoinSpeed` delivers join performance metrics, which the skill calls useful for performance monitoring dashboards. Component View, the embeddable option, handles events with `on()` and `off()` instead.